**Can my MCP App open beside the Claude conversation on its own, so nobody has to click anything?**

You can ask Claude for that from your server. Set `preferredDisplayMode` to `fullscreen` in `_meta.ui` of the view's `ui://` resource, on the content item in the `resources/read` result. A view is one rendered instance of your app's UI, and `fullscreen` is the mode that Claude reports for the side panel.

```json
{
  "uri": "ui://example/home",
  "mimeType": "text/html;profile=mcp-app",
  "text": "<!DOCTYPE html>...",
  "_meta": { "ui": { "preferredDisplayMode": "fullscreen" } }
}
```

With the MCP Apps SDK, return this item in `contents` from the read callback that you pass to `registerAppResource()`. The side panel isn't available in every organization or conversation. The field is also an extension outside the MCP Apps specification, and the place where you declare it can change.